Window overlap is one of two remedies for late-indexed activities when polling the Activity Feed of Anthropic's Compliance API by time range. Each new window is widened so that it overlaps the previous one by a few minutes. The other remedy is a periodic reconciliation pass that re-queries an older window. Under either remedy the client reads some activities more than once, and it deduplicates them on the activity `id`.